Effort through the Messages API (`output_config.effort`, which sets how many tokens Claude spends) covers a different number of models on each group of cloud platforms. Claude Models on Google Cloud (Anthropic managed), Claude Models on Google Cloud (Google managed) and Microsoft Foundry (hosted on Anthropic) list 18 each. Amazon Bedrock (bedrock-runtime) lists 17, Claude Platform on AWS 15, Amazon Bedrock 11, and Microsoft Foundry (hosted on Azure) 7.